**How to prepare a first meeting with the weekly-prep-brief skill**

These steps follow the briefing guide of the weekly-prep-brief skill in the Common Room plugin, a partner-built plugin in Anthropic's knowledge-work-plugins repository that connects Claude to Common Room's MCP server. They describe what the guide tells Claude to do when a rep's week includes a first meeting with a brand new prospect.

1. **Set the depth to full.** The guide's entry for a brand new prospect reads "Full contact + account — first impressions matter". Claude researches both the contact and the account.

2. **State any lack of data.** If Common Room has no data on the account, Claude says so explicitly in the brief.

3. **Run outside research in that case.** With no Common Room data available, Claude turns to external web research.

4. **Point the rep to colleagues.** In the same no-data case, Claude recommends that the rep check with their team for offline context.

5. **Look for an opener.** The guide names three kinds of item for this purpose: recent company funding, a product milestone, and strong community advocacy. Any of them counts as a week overview priority, which means that Claude flags it prominently at the top of the brief for the rep to use as an opener.

As an illustration, a rep might be meeting a prospect that has no data in Common Room but recently received funding. Claude would note the missing data, carry out web research, flag the funding at the top of the brief as an opener, and recommend that the rep ask teammates for offline context.